Finding elements, typing, clicking and swiping on a Kobiton device are WebDriver actions that a user can request in natural language, as are device operations like adb shell. The user's intent is turned into command-line (CLI) commands, which allows interactive testing on the Kobiton mobile testing platform. Within the Claude marketplace's Testing plugin, the skill responsible for that translation is run-interactive-session.